**Q: I'm new to the Google Drive API and saw there's more than one way to upload. How do I know which to pick for my file?**

Size and metadata decide it. The Google Drive API v3 reference in the google-drive-api skill of Anthropic's claude-tag-plugins repository describes three `uploadType` modes on the upload host, `https://www.googleapis.com/upload/drive/v3/files`.

`media` handles files of 5 MB or less and carries content only, with no metadata. You send a `POST` or `PATCH` with the file's `Content-Type` and the raw body.

`multipart` has the same 5 MB ceiling but sends metadata and content in one call, as `multipart/related` or as `-F` form parts. Part 1 is the JSON metadata and part 2 is the content.

`resumable` is for files over 5 MB, or for cases where network reliability matters.